Suppose every new project at a company gets its own Slack channel, and Claude needs different instructions in each one. Claude takes part in Slack through Claude Tag, answering in the thread whenever someone mentions it. Instead of having a person adjust each channel manually, a Claude Enterprise organization can let its own software configure the channels, audit their settings, and decide what Claude may access there. Workspace settings can be managed the same way. The beta interface that makes this possible is the Claude Tag API.